`handleDisconnection` is the function that responds to a dropped connection in the example Meeting SDK bot for Linux in the Zoom plugin (anthropics/knowledge-work-plugins). It begins with `reconnectionAttempt++`, incrementing the reconnection counter. Once the counter reaches `config.reconnect_max_attempts`, the bot gives up, calls `cleanup()`, reports the failure through `notifyFailure`, and returns without scheduling a rejoin:

```cpp
if (reconnectionAttempt >= config.reconnect_max_attempts) {
    cerr << "[RECONNECT] Giving up after " 
         << reconnectionAttempt << " attempts" << endl;
    cleanup();
    notifyFailure("Max reconnection attempts exceeded");
    return;
}
```